**Two caching puzzles with Claude's thinking: input counts include reasoning I never see twice, and slow jobs lose their hits. Bugs?**

Neither is a bug. When the Claude API reads a thinking block from the prompt cache, that block counts as input tokens, even though it isn't shown to you again. Your input numbers therefore reflect cached reasoning along with the visible text.

The lost hits are likely a timing problem. A task with long thinking can outlast the 5-minute cache, so the entry is gone by the time the next request arrives. Use the 1-hour cache duration for those jobs; it keeps cache hits across tasks where Claude thinks for a long time.